**Q: Claude Code tells me a hook was skipped because some mod "runs first and sent the event on past it". Is that mine to fix, or someone else's?**

That depends on whether you put the mod in your own settings. The full message names the mod in quotes:

```text
hook was skipped. "<mod>" runs first and sent the event on past it.
```

Check the `prependPlugins` setting in your user settings. If you listed the quoted mod there, change that mod. If it isn't in `prependPlugins` in your user settings, ask your administrator about it.